### I approved the call, so why hasn't my tool run?

*I assumed that confirming a custom tool in Claude Managed Agents makes the platform execute it. I sent `"result": "allow"` from Python and my function never ran.*

Confirmation only records the decision. Your client still runs a custom tool itself. For an `agent.custom_tool_use` event with `evaluated_permission == "ask"`, an approval takes two events in a fixed order: the `user.tool_confirmation` first, then a `user.custom_tool_result` with the output you get from running the tool after confirming.

```python
client.beta.sessions.events.send(session.id, events=[
    {"type": "user.tool_confirmation", "tool_use_id": event.id, "result": "allow"},
])
client.beta.sessions.events.send(session.id, events=[
    {"type": "user.custom_tool_result", "custom_tool_use_id": event.id,
     "content": [{"type": "text", "text": call_tool(event.name, event.input)}]},
])
```

`call_tool` stands for your own function. You sent the first event; the second is the one missing.